A head of research technology at an asset manager is deciding which colleagues should try a new way of working with market data in Claude. Her list includes two credit analysts, a portfolio manager, a rates trader, a macro strategist and an office manager.

For the LSEG plugin for Claude, the marketplace listing answers the question in one line: it is "Designed for analysts, portfolio managers, traders, and strategists with active LSEG data entitlements." Two things follow for her list. The four investment roles match the audience that the listing names, and the office manager's role does not appear in it. The role alone is also only half of the description, so she checks whether each candidate holds an active LSEG data entitlement, since the plugin's content is LSEG's market data and analytics.